**`suggestions` in `canUseTool` (TypeScript Agent SDK)**

`suggestions` is an optional `PermissionUpdate[]` that the TypeScript Agent SDK passes to the `canUseTool` permission callback. It holds suggested permission updates so that the user is not prompted again for this tool. A Bash prompt can include a suggestion whose destination is `localSettings`. Returning that suggestion in `updatedPermissions` writes the rule to `.claude/settings.local.json`, where it persists across sessions.

```typescript
const canUseTool: CanUseTool = async (toolName, input, { suggestions }) => ({
  behavior: "allow",
  updatedPermissions: suggestions
});
```